Which cloud should host a materials-science literature assistant built on Claude Mythos 5.2? The university team behind it is comparing Claude Platform on AWS with Claude Models on Google Cloud (Anthropic managed), and its reading sessions outgrow the context window unless older turns are condensed.

Compaction, a beta feature that replaces older context with a summary, separates the two. Claude Models on Google Cloud (Anthropic managed) lists Claude Mythos 5.2, 5.1 and 5 for both the Messages API and Managed Agents. Claude Platform on AWS lists no Claude Mythos model for compaction through either one.

Keeping Mythos 5.2 therefore points to the Google Cloud option. With the Messages API there, add a `compact_20260112` edit to `context_management.edits` and send the `compact-2026-01-12` header; Managed Agents compacts without opting in. Choosing Claude Platform on AWS means another listed model, such as Claude Opus 5.6.